The appeals process of the MCP Registry Moderation Policy runs through GitHub. To contest the removal of a Model Context Protocol (MCP) server from the official MCP Registry, which is in preview, open an issue on the repository at https://github.com/modelcontextprotocol/registry. The issue needs two things: the name of the server, and why you believe the server doesn't meet the criteria for removal (illegal content, malware, spam, or non-functioning).